To isolate usage from Claude Managed Agents (beta) sessions started with a workspace key or by a deployment, look for the Anthropic-managed service account on the Claude Console's **Usage** page. Switch **Group by** to **API key** and find the usage labeled **Managed Agents**. Alternatively, look for the account's `svac_...` ID, which is how it is listed in the **Account** filter.